An IT director at a publishing house locked Claude Code to a fixed set of servers by deploying `managed-mcp.json`, the file that gives administrators exclusive control over MCP servers. Her editors' tooling team also relies on connectors from claude.ai and wants them available next to the fixed set.

She doesn't need to remove the file. The `allowAllClaudeAiMcps` setting loads the claude.ai connectors that Claude Code fetches itself alongside `managed-mcp.json`. It works from managed settings sources only and has no effect elsewhere, so she delivers it through server-managed settings, `managed-settings.json`, an MDM profile, or the registry.

Cloud sessions are an exception. If the host that runs a cloud session has a `managed-mcp.json`, that file still suppresses the session's connectors, even with the setting in place.